**Q: How do I just look at my whole deck without being quizzed? Law-student plugin, flashcards skill.**

Use the `--review` mode:

```
/law-student:flashcards Contracts --review
```

In the law-student plugin from Anthropic's claude-for-legal repository, this mode of the flashcards skill shows all the cards in a subject, grouped by bucket. Buckets are the four progress stages a card can be in: new, learning, review and mastered. The skill describes the mode as useful for two things, scanning what is in the deck and manually adjusting card content. It is the browsing counterpart to `--drill`, which presents questions one at a time and waits for your answers.